**Q: Some of our older environment update records in the Claude Compliance API show `custom_only` as the network mode. Is that bad data? I thought the modes were just limited and unrestricted.**

A: The data is fine. `custom_only` and `package_managers_and_custom` are earlier forms of `limited`, and they may appear on older records. In an `environment_updated` activity from `GET /v1/compliance/activities`, the `network` entry of the `updates` array gives the networking mode before the change in `previous_value` and after it in `current_value`. Five values are possible: `"limited"`, `"unrestricted"`, `"unspecified"`, `"custom_only"` and `"package_managers_and_custom"`.

A `network` entry doesn't always mean the mode itself moved. It is also recorded when the host allowlist changes, or when the setting for package-manager or MCP server egress changes.